`/wasted-spend` is a command in the Adspirer Search Ads plugin for Claude that looks for spend in Google Ads and Microsoft Advertising that is not converting. Examples of what it examines include search terms, keywords and campaigns. The command then proposes fixes, and those fixes are applied only after the user approves them.